"Keep it structured and use the usual headings" is an abstract instruction, and it is the weaker way to control the form of Claude's answer. Showing works better than telling: a prompt holding a concrete specimen of the desired result constrains the response more effectively than a general description does. If the goal is JSON matching a schema, structured outputs is the feature to pick, unless a schema is too rigid for the job. Otherwise, paste in the specimen. This prompting technique is known as constraining with examples.